**Q: `Couldn't start Claude Code on <host>`, and the details say `No AWS config found`. This is Claude Desktop over SSH. Which machine is missing what?**

The remote host is the one to check. Claude Desktop shows this card when it sees neither a `config` file nor a `credentials` file in the host's AWS folder.

There are two ways to resolve it. Either add the named profile on the host, or make the files readable for the user's account. Have the user try again afterward.

One more check applies if your organization uses a launcher, a program meant to start Claude Code on the host. If a launcher should be starting Claude Code here, confirm that the host names one.